An eval harness's cost ledger is its own record of what a Claude run cost, and it can differ from what an API customer pays. The Claude API bills cached tokens using exact token counts from the cache breakpoints, whereas a harness may count cache reads and writes in a different way. As a result, the same run can show materially different costs under different accountings. Before quoting an absolute cost from the ledger, check how it prices cache reads and cache writes.